A large Claude project can be handled without loading every uploaded file into memory. Once a project on a paid plan (Pro, Max, Ultra, Team, or Enterprise) is running in RAG mode, meaning retrieval augmented generation, Claude looks through the documents and brings back just the material that bears most on the user's question. It performs that lookup with the project knowledge search tool.